The manager of a public library's catalog chatbot asks her developer to switch on Anthropic's enterprise safeguards by Friday. The chatbot reaches Claude through Amazon Bedrock, so the developer's first question is which company to approach and which console to open.

The feature is Enterprise Frontier Safeguards (EFS), and on Amazon Bedrock both halves of the job belong to AWS. The developer gets access through AWS and then configures EFS through AWS. The Claude Console plays no part in either step for a Bedrock deployment. The configuration steps are in AWS's setup guide at https://docs.aws.amazon.com/bedrock/latest/userguide/anthropic-efs-enterprise-data-controls.html.

The manager should also hear that EFS on Bedrock is in beta. During the beta, some controls and data retention can differ from what Anthropic's EFS guide describes, and AWS is the party to ask for details.